# Worked example: a Claude Code worktree that starts from unpushed work

Mara is on a feature branch with several commits that exist only on her laptop. She starts Claude Code with the `--worktree` flag so that it works in a git worktree, a separate working directory of the same repository. The new worktree has none of her commits.

The reason is `worktree.baseRef`, the setting that selects the ref new worktrees branch from. Mara never set it, so the default `"fresh"` applied, and the worktree came from `origin/<default-branch>` as a clean match for the remote. She wants the other value, `"head"`, which branches from her current local `HEAD` and carries unpushed commits and feature-branch state along.

Her project also has a large `node_modules` directory. She edits her `settings.json` to cover both needs:

```json
{
  "worktree": {
    "baseRef": "head",
    "symlinkDirectories": ["node_modules"]
  }
}
```

New worktrees now branch from her `HEAD`, and each gets `node_modules` as a symlink to the main repository's directory.

Next she needs her `.env` file, which git ignores, copied into each new worktree. For gitignored files, Claude Code uses a `.worktreeinclude` file in the project root instead of a setting, so she adds one there.

Later, Mara runs a session from inside a linked worktree, meaning one of the additional worktrees and not the main checkout. A worktree created from that session starts at the linked worktree's commit. That result is correct: inside a linked worktree, `"head"` resolves to that worktree's own `HEAD`, not to the `HEAD` of the main checkout.